**Five kinds of incomplete content block**

Five block types in the Claude beta Messages API describe incomplete content. Text is covered by `BetaIncompleteTextBlock` and thinking by `BetaIncompleteThinkingBlock`. The other three concern tool calls: `BetaIncompleteToolUseBlock` for tool use, `BetaIncompleteServerToolUseBlock` for server tool use, and `BetaIncompleteMCPToolUseBlock` for MCP tool use. Code that handles incomplete content can meet any one of the five, and the union type that groups them is called `BetaIncompleteContentBlock`.